A team lead at a small property-management firm is dividing a video-calling feature between two developers, one strong in C++ and one who works only in C#. He needs to know which kind of data each part of the program handles.

The Zoom plugin in anthropics/knowledge-work-plugins answers this in its UI Integration Guide for Zoom Video SDK Windows. In the WinForms architecture, each layer has its own material:

- The native SDK (`videosdk.dll`) delivers callbacks and raw video frames of type `YUVRawDataI420`.
- The C++/CLI wrapper (`ZoomSDKManager`) uses `gcroot<T^>`, which lets native code hold a reference to a managed object, and performs the YUV→RGB conversion.
- The C# WinForms layer (`MainForm.cs`) consumes events and `Bitmap^` objects.

The C++ developer can own the callbacks and the color conversion, while the C# developer subscribes to events and displays finished bitmaps.